Six months after rolling out an AI coding tool to several hundred engineers, a vice president of engineering is called into a budget review. The finance lead wants to know how much the company is paying and whether it is getting enough back. The on-demand webinar "How to control costs and show ROI for Claude Code on Google Cloud," available on claude.com, is built around this exchange. It says that teams running Claude Code at scale eventually get the same two questions: what is this costing us, and are the results worth the investment? The webinar is technical and sets out to show how to answer both. ROI means return on investment. The speakers are Roy Arsan (Applied AI, Anthropic) and Ivan Nardini (Developer Relations Engineer, AI/ML, at Google Cloud).